**Q: I registered `<CANNOT_REVIEW>` as a stop string on my Claude API calls. How does my code know that it triggered, rather than the response running out of room?**

Check the response's `stop_reason`. When a string registered in `stop_sequences` halts generation, `stop_reason` is `stop_sequence`, which shows that your sentinel (the marker that the model emits when it can't proceed) fired. A response cut off by the token ceiling reports `max_tokens` instead.

With Anthropic's Python SDK, where `MODEL`, `system_prompt` and `messages` are your own values:

```python
r = client.messages.create(
    model=MODEL,
    max_tokens=4096,
    stop_sequences=["<CANNOT_REVIEW>"],
    system=system_prompt,
    messages=messages,
)

if r.stop_reason == "stop_sequence":
    print("sentinel fired, generation halted")
elif r.stop_reason == "max_tokens":
    print("cut off at the token ceiling")
```